**I opened "View effective role" for a member and tried to switch a capability off there, but nothing is editable. How is this screen meant to be used?**

It's for inspection only. On Claude Enterprise plans, the "View effective role" modal is read-only. It lists the member's assigned roles and has three tabs. Capabilities shows each capability with a "Granted by [role name]" label. Permissions shows each admin permission area with its effective level (No access, Can view, or Can manage) and the granting role. Connectors shows each connector's effective permission level and the role behind it. To alter what the member can do, note which role grants the item, then edit the roles assigned to their groups in Organization settings > Roles.